Missing terms in the portal call for three questions to your Anthropic account team: can we offer our customers zero data retention (ZDR), which terms apply, and how do we accept them? A company with no account team asks the Anthropic sales team. Earlier acceptance of ZDR terms raises another question for the account team, namely whether new terms are needed. The place to look is the Verification Portal (https://portal.anthropic.com/programs/platform-terms), reached from the Claude Console for Claude Platform on AWS and Claude Models on Google Cloud (Anthropic managed) organizations, under **Platform Zero Data Retention terms**.